**Coupler.io for Claude: Questions and Answers**

*What is Coupler.io listed as?*

The Claude plugin marketplace on claude.com presents Coupler.io as a way to bring in data from hundreds of data sources and apps so that the data can be analyzed with Claude.

*Can data from different places be analyzed together?*

According to the listing, it can. Blending is one of the key features named there: a user combines data from multiple sources and works with the combined data inside the AI chat. The listing sums up this way of working as "Turn your data into dialogue," and it names three activities that happen directly in Claude, which are analyzing, exploring and automating insights.

*What does the listing say about big data?*

Under the label "Analyze big data with AI," it states: "Coupler.io MCP enables Claude to handle large datasets without limits, so you get complete insights without context window restrictions." MCP stands for Model Context Protocol, and a context window is the amount of material a model can work with at once. The statement about having no limits is a claim made in Coupler.io's listing.

*Which tools does it include?*

The Tools part of the listing has four entries, given in this order: `get-data`, `get-schema`, `list-dataflows` and `get-dataflow`. All four names are lowercase and hyphenated, and "dataflow" is written as a single word in the last two.